**What's the MCP inspector, and why do people mention it when setting up auth for Claude?**

It is a tool that can guide you through obtaining an OAuth access token for testing. That matters because Claude's MCP connector, a beta Messages API feature for reaching remote Model Context Protocol (MCP) servers, needs a token in hand before it can call an OAuth-protected server. With Node.js installed on your machine, start it like this:

```bash
npx @modelcontextprotocol/inspector
```

After you finish its OAuth flow, copy the `access_token` value and paste it into the `authorization_token` field of the server's entry in `mcp_servers`. The two names differ, which is easy to trip over. Treat this as a testing route; your application remains responsible for completing OAuth and refreshing tokens.